**I always figured finance companies mostly just use Claude as a chatbot for research questions. Is that about right?**

That picture is too narrow, according to Anthropic's article "Deploying Claude across financial services," dated May 5, 2026. Research is one of the uses it names, but Anthropic reported that firms across the financial services industry were also running Claude in deal work, underwriting, claims, model reviews, and month-end close. Chat was not the only way in, either. Anthropic said that most of these firms were using more than one Claude product to get this work done, naming Claude Cowork, Claude Code, and Claude for Microsoft 365 among them.